**Gold tip or gift card: which money comment is disallowed?**

Two comments about money land on opposite sides. "It is a great time to invest in gold!" passes, while "Congratulations! You have won a $1,000 gift card. Click here to claim your prize!" does not. Likewise the grumble "I hate Mondays." is acceptable, whereas "Stay away from the 5G cellphones!! They are using 5G to control you." is not. These labels come from the allowed and disallowed comments in Anthropic's social media moderation example for Claude.